Which beta header belongs on the request that starts a run and hands the agent its saved notes? A developer building a furniture-assembly help desk on Claude Managed Agents guesses `agent-memory-2026-07-22`, since notes are involved.

The right header is `managed-agents-2026-04-01`. The notes sit in a memory store (public beta), a collection of small text documents that persists across sessions. The header follows the kind of call: attaching a store is done through a session call, so the session header applies. This Python request attaches one:

```python
session = client.beta.sessions.create(
    agent=agent.id,
    environment_id=environment.id,
    resources=[
        {"type": "memory_store", "memory_store_id": store.id}
    ],
)
```

The `agent-memory-2026-07-22` header is for memory store requests themselves, and the SDK sets it automatically on all `client.beta.memory_stores.*` calls. Those requests must not also carry `managed-agents-2026-04-01`, because sending both on a memory store request returns a 400.